Dalia builds an inventory assistant that reaches a warehouse system through an MCP server, and she attaches the server and its credentials to each individual call. Now she is adding a tool loop and wonders which credentials later requests will carry.

With message threads, the beta helper in the Anthropic Ruby SDK that keeps a conversation on the server, the right place changes. Anyone who uses a tool runner or might resume a stopped reply by hand should set credentials and MCP servers when creating the thread (`client.beta.messages.thread`) or the runner, not per call. A resume reuses the params and `extra_headers` of the call that stopped, credentials included, but for that one request only.

For values that Dalia still passes per call, she has to pass them again after any failed call or broken stream, and also when she passes a token or disables resumption.